**Q: I'm new to administering this. If someone runs `claude mcp serve`, do our organization's permission rules still protect Claude Code's tools?**

They don't. This command gives another program access to Claude Code's tools:

```bash
claude mcp serve
```

Calls that come from that program skip your organization's permission rules. One protection remains: the sandbox from the **Allowed egress hosts** setting in the Enterprise Admin Console still applies. That sandbox covers Bash commands on macOS, Linux, and WSL2, while on native Windows, or where the sandbox can't start, the host list doesn't limit Bash commands. A developer needs no administrator access to run the command, and only controls outside Claude Code limit this way around your permission rules.